One page is the length of the brief a non-lawyer gets when they answer that no attorney has reviewed a Data Processing Agreement with them before signing. The user takes it to an attorney. On it are the counterparty's identity, whether the company acts as processor or controller, each playbook deviation and its resolution, fallback decisions still open, and three questions to put to the attorney before execution. Claude produces this brief under the `dpa-review` skill in Anthropic's claude-for-legal repository.